Tanium Cloud, an endpoint security and management product, can find and fix three kinds of problems autonomously, according to its Claude Marketplace listing: vulnerabilities, misconfigurations and missing patches. The listing presents this capability as converging IT operations and security on one platform, so that both functions work from the same product.